**When organization publishing to the MCP Registry silently fails to appear**

A GitHub Personal Access Token (PAT) can log in through `mcp-publisher`, publish to the personal namespace, and give no warning that the organization namespace is missing. On the official MCP (Model Context Protocol) Registry, in preview, this happens when the token cannot reveal the user's organization role. The fix depends on the token type: fine-grained tokens are granted Organization permissions → Members → Read-only, and classic tokens are granted the `read:org` scope.